A newly hired general counsel inherits a family of subsidiaries. He already knows which filings are due this quarter, and what he wants now is a wider picture of the shape the companies are in and what to fix first.

In Anthropic's claude-for-legal repository, the corporate-legal plugin's entity-compliance skill offers a health audit, its Mode 4:

```
/corporate-legal:entity-compliance --audit
```

The audit is a broader review than filing status alone. It covers five areas: filing compliance (overdue items and unknown-status items), entity health, good standing gaps, foreign qualification gaps and intercompany agreement gaps. Under filing compliance, the report counts overdue and unknown items and suggests running `--sweep`, the mode that walks through such items one by one, to confirm the unknown ones. The report closes with a numbered list of recommended actions, with the highest priority action first.